A data class has a drawback for a library such as the Anthropic Java SDK: adding a new field to one is not backwards compatible. The SDK, which gives Java applications access to the Claude API, avoids introducing a breaking change every time a field is added to a class. It therefore does not use data classes, and its requests are created with the builder pattern.